**Running a status line on Windows devices that restrict scripts**

Some Windows devices block scripts entirely through Group Policy, and there the program that prints the status line for Claude Desktop on third-party (3P) should be a `.cmd` or `.exe` file. Other devices accept signed scripts only. A PowerShell script works on those after two steps: signing it with a certificate every device trusts, and placing the certificate in the Trusted Publishers store of every device. A blocked `.ps1` script ends with exit code 1, which hides the line. The setting behind both cases is the execution policy.